**Questions and Answers on the Pitch Agent's Slide Elements**

The Pitch Agent is one of the workflow agents in Anthropic's anthropics/financial-services repository. Its pitch-deck skill includes formatting-standards.md, a reference file of PowerPoint formatting guidance for pitch decks.

*What does a pitch deck slide commonly contain?*
The reference lists a header section with title and subtitle, content boxes with label sidebars, tables for structured data, charts for representing data visually, and a footnote bar at the slide bottom. Layouts vary with content requirements and template design, and the specific layout should follow the template provided.

*How should text be presented in a content box?*
It should be broken into scannable bullet points, and unstructured text dumps should be avoided. In the reference's illustration of the correct structure, each category begins with a bullet symbol and its examples are indented in parentheses on the next line:

```
✓  Online tutoring marketplaces
   (italki, Preply, Cambly)
```

*How are table columns aligned?*
Text columns are left-aligned in both header and content, while numeric columns are either center-aligned or right-aligned. Headers line up with the content of their columns.

*How wide should a table be?*
It should fill the width of its designated section. Tables floating in white space are to be avoided.

*What comes across when a chart is pasted from Excel?*
Only the chart is pasted, without the data tables behind it.

*What has to be checked after pasting the chart?*
The chart is resized to fill its designated area so that it does not look like a tiny thumbnail, and its aspect ratio is maintained to avoid distortion. Axis labels, legends and data labels must all be legible.